Volunteers for a local-history archive submit notes that a research agent should retain. The organizer would like their import tool to add notes only, never to remove any.

IAM actions on Claude Platform on AWS do not split along that line. The notes are memories in a Claude Managed Agents memory store, and `UpdateMemoryStore` authorizes all five of these routes:

```text
POST   /v1/memory_stores/{id}
POST   /v1/memory_stores/{id}/memories
POST   /v1/memory_stores/{id}/memories/{id}
DELETE /v1/memory_stores/{id}/memories/{id}
POST   /v1/memory_stores/{id}/memory_versions/{id}/redact
```

The tool needs `aws-external-anthropic:UpdateMemoryStore` to write memories, and with it the tool can also delete memories and redact memory versions. An add-only rule would have to live in the tool's own code. Deleting the whole store remains separate, under `DeleteMemoryStore`.